**Does a rejected edit to a live Linked billing app roll back?**

A rejected edit to a live Linked billing app isn't reverted; it stays in effect, while new connections remain restricted to people on the test users list. Making further edits won't put the app back in the review queue, and republishing isn't available to the developer. Only a request to Anthropic support asks for a new review. The Claude Console labels this state **Not approved**. Linked billing is part of Claude Platform OAuth (beta).